Tool-call batching on Claude Fable 5.1 means getting the model to request all of its independent tool calls in one response. What batching improves is efficiency. Answer quality is unaffected when Claude Fable 5.1 issues those calls one at a time, as it might in coding and computer-use loops where the calls are implied by the task. The gain from batching lies in removing extra turns, since every added turn consumes tokens, a round trip and wall-clock time.